**New to Claude Code. What file do I write a skill in, and where can I learn to make one?**

The file is SKILL.md. A skill is guidance that Claude Code reads automatically when a request matches, and its SKILL.md needs valid frontmatter, which is the block of settings at the top of the file. For instruction, take the Claude Academy course "Introduction to agent skills". One of its learning goals is creating a skill from scratch with valid SKILL.md frontmatter, and it pairs that with verifying that the skill loads, so you confirm Claude Code has picked up what you wrote.